The digest command in Anthropic's Enterprise Search plugin takes a flag that sets the time window of the activity summary it produces. Its argument hint reads:

```
[--daily | --weekly | --since <date>]
```

`--daily` covers the last 24 hours, and it is also the default when the user gives no flag. `--weekly` covers the last 7 days. The third option, `--since <date>`, lets the user choose a custom range instead of either fixed window.